The head of internal tools at a publisher suspects that editors have been creating their own Claude add-ons alongside the official ones, and he wants a single inventory. List Plugins, a beta endpoint of the Claude API, returns the Plugins created under the organization, newest first:

```
GET /v1/organizations/plugins
GET /v1/organizations/plugins/{plugin_id}
```

The list covers two places where Plugins live: the organization's own plugin marketplaces and members' personal plugin marketplaces. The editors' personal Plugins therefore appear in the same results as those in the company's marketplaces, with the most recent creations at the start. When one entry needs a closer look, the second call, Get Plugin, retrieves that Plugin by ID.